**Q: I learned COPPA years ago and haven't kept up. What does the privacy-legal plugin's currency file say actually changed in 2025?**

The Privacy Currency Watch, a reference file in the privacy-legal plugin of Anthropic's claude-for-legal repository last verified on 2026-05-10, lists four major changes in the 2025 Amendments to COPPA (16 CFR Part 312). Biometric identifiers and government IDs became "personal information". Third-party disclosure tied to targeted advertising now requires separate verifiable parental consent. A written information security program became mandatory, and indefinite retention was prohibited. The file gives April 22, 2026 as the compliance deadline for the amendments and says to verify these points on the FTC's COPPA page.